**Q: Is the local rules step of the legal-clinic guide builder where I first set my state and main court?**

No. The state and primary court are already set at cold-start, the plugin's initial setup interview, under `## Jurisdiction` in the plugin's `CLAUDE.md`. In the legal-clinic plugin (anthropics/claude-for-legal), the local rules step of `/legal-clinic:build-guide` is for rules and forms specific to the practice area. Claude offers to capture a short list of pointers that student-facing skills should use when drafting or advising. The skill's examples include "Housing Court standing order on summary process answers," "USCIS filing address for the local field office," and "Family Court self-help center forms and where to find them."